**Q: Setting aside the chart and dashboard tools, what else does the Sisense connector for Claude expose?**

Sisense MCP, the connector that links Claude to Sisense analytics, lists six tools outside its widget, chart and dashboard groups:

- `getDataSources`
- `getDataSourceFields`
- `getDataPreview`
- `buildQuery`
- `loadSkill`
- `listPulses`

They sit alongside tools such as `createWidget` and `loadDashboard` in the connector's tool list. The capabilities described for the connector include discovering accessible data sources, inspecting a model's tables and fields, having Sisense build and run a query from a plain-language question, and checking Pulses.